**Remote sessions in Claude Code for VS Code**

Remote sessions were added to Claude Code's VS Code extension in version 2.1.33. They allow OAuth users to browse and resume sessions from claude.ai. The VS Code session picker was extended in the same release: it gained the git branch and the message count, and it supports searching by branch name.